**Q: Our company keeps a dozen plugin marketplace repos under one GitHub organization. As the Claude Code admin, do I have to list each repo separately to allow them?**

No. Claude Code 2.1.223, released August 6, 2026, added owner wildcard entries to two managed settings. An entry written as `"owner/*"`, with your GitHub organization's name in place of `owner`, covers every marketplace repository under that organization. Put it in `strictKnownMarketplaces` to allow all of those repos, or in `blockedMarketplaces` to block all of them. For an organization named `acme`, the wildcard reads `"acme/*"`. Since wildcard support arrived in 2.1.223, run `claude --version` on a machine to confirm that its installed version includes it.